Kwame, a project manager at a language school, must split "build something that attends and records our Zoom classes" into tickets for two developers. He needs to know the pieces and their order.

The Meeting SDK Bot (Linux) guide in the partner-built Zoom plugin for Claude describes the flow of a bot that joins meetings as a visible participant in five stages:

1. **Pre-join REST API calls** get the meeting schedule and a token for joining on behalf of a user.
2. **Joining with retry** repeats until the owner is present, stopping after a set number of attempts.
3. **Starting raw recording** includes subscribing to raw audio and video.
4. **Processing media streams** handles PCM audio data and YUV420 video frames.
5. **Mid-meeting connection monitoring** detects disconnections and retries with exponential backoff, up to a limit.

Kwame can write one ticket per stage, in that sequence.